To see which user profiles exist in your organization on the Claude API, send a GET request to `/v1/user_profiles`. The results arrive newest first unless you ask for another order. This operation is named List User Profiles, and it belongs to the beta part of the Claude API. It covers the profiles of your own organization and hands them back one page at a time.